**Q: What does Claude pull from the Inventory Reconciliation tab of a TRES Finance Ledger Reconciliation export, and does that tab exist in any other report?**

A: On that tab, an asset with a non-zero value in the Check (T) or Check ($) column has an inventory discrepancy. The playbook of the TRES Finance plugin's `tres-report-analyzer` skill tells Claude to count those assets, report how many pass versus fail, and name the top 3 failing assets ranked by absolute check amount. The tab does appear elsewhere: the Cost Basis Roll Forward report has an Inventory Reconciliation tab with the same structure as Ledger Reconciliation's, and for it Claude counts pass and fail by asset.